Elena copied startup code from Zoom's official demo into her Windows app, and she notices that it quits outright if a licence check fails. She wonders whether her own app needs to be that strict.

The check is `HasLicense()`, a method of the `ICustomizedUIMgr` interface in the Zoom Meeting SDK for Windows. The official SDK demo treats it as a hard gate and aborts when the result isn't `SDKERR_SUCCESS`:

```cpp
SDKError err = m_pCustomUIMgr->HasLicense();
if (err != SDKERR_SUCCESS) {
    // Demo aborts here
}
```

The Zoom plugin's Custom UI architecture page takes a softer line. It says that, in practice, modern SDK licenses may include Custom UI (the mode in which the app supplies its own meeting window) by default. In its view it is safe to log a warning and continue when the check fails, because the SDK will return errors on actual API calls if the license is truly missing.